# Briefing: Anthropic's default context setup for long-running computer use agents

**Origin.** Anthropic's article "Best practices for computer and browser use with Claude" (May 13, 2026), whose recommendations apply to the Claude 4.6 family (Opus 4.6, Sonnet 4.6, Haiku 4.5) and Claude Opus 4.7, proposes a three-layer default.

**Layer 1, cache breakpoints.** A breakpoint marks content for prompt caching. One goes on the stable prefix and three go on trailing tool results, and they are cleared and re-placed each turn.

**Layer 2, rolling buffer.** Older screenshots are replaced with placeholders in batches, in a cache-aware way, using keep_n = 3 and interval = 25.

**Layer 3, compaction.** The server summarizes the conversation at around 150k input tokens using a custom prompt, and the client truncates its own history so both views match. Server-side compaction is in beta. Anthropic's minimal example passes only `{"edits": [{"type": "compact_20260112"}]}` as `context_management`; the customized call below adds a trigger and `COMPACT_PROMPT`, a string containing the developer's summarization prompt.

```python
response = client.beta.messages.create(
    model="claude-opus-4-7",
    max_tokens=16000,
    betas=["compact-2026-01-12", "computer-use-2025-11-24"],
    context_management={
        "edits": [
            {
                "type": "compact_20260112",
                "trigger": {"type": "input_tokens", "value": 150_000},
                "instructions": COMPACT_PROMPT,
            }
        ]
    },
    messages=[...],
    tools=[...],
)
```

**Expected result.** Anthropic says a typical long-horizon session with all three layers will hit the prompt cache on the vast majority of turns, hold total input tokens well below the context window, and retain enough history through compaction that the agent doesn't lose track of the task.

**Fallback.** Where a model lacks server-side compaction, or a team wants full control, compaction can run on the client. The harness checks total input tokens in the usage field after every call. Past a threshold such as 90% of the context window, it sends the conversation to a summarizer model with the compaction prompt as system prompt, replaces history with the summary and a few recent screenshots, and resumes the loop.